**What can the Email Marketing for GoHighLevel plugin do with my existing email templates?**

Templates are handled by the manage-email-templates skill in Email Marketing for GoHighLevel, the MakeBox plugin in the Claude marketplace. It does three kinds of work: it lists the email templates in GoHighLevel, it saves an email as a new template, and it changes a template's text, subject or name. Its description says to use it when someone asks for their email templates or says "save this as a template."